# Memo to an engineering director: the case for IP allowlisting on Claude Platform

**Request.** Approve turning on IP allowlisting for our Claude Platform organization, paired with shorter-lived credentials.

**What we gain.** With the feature on, covered requests are accepted only from IP ranges that we specify. An attacker who obtains one of our API keys would find it much harder to use, which can prevent data leaks and lowers the chance that we are billed for abusive use. Claude Enterprise organizations have a separate allowlist of their own, which offers the same protection when a user's sign-in is stolen.

**What it reaches.** Access to the Claude Console UI is restricted. So are specific Claude API endpoints, specific Claude Managed Agents endpoints, and two organization APIs, the Admin API and the Compliance API, when they are called with a key that covers only this organization.

**What it misses.** The list has no effect on Claude in Amazon Bedrock, Claude Platform on AWS, Claude Models on Google Cloud, or Claude in Microsoft Foundry. Any workload that we run through those platforms stays outside this control.

**Why the request has two parts.** Location is the only thing that the allowlist limits; a key stays valid just as long as before. We propose to set a short key expiration, or to adopt Workload Identity Federation, which replaces keys with short-lived tokens. Either step is safer than allowlisting by itself.

**Maturity and terms.** The feature is in beta, so its settings and behavior can change while the beta lasts. We would use it under our agreement with Anthropic, such as the Commercial Terms of Service and the Service Specific Terms.